Marco, a contractor brought in to help a freight company, opened Claude Code and immediately asked about one obscure function. The answer was full of in-house words like "consignment leg" that meant nothing to him yet. When exploring a new codebase with Claude Code, the recommended order runs the other way: begin with broad questions, then narrow down to specific areas. Marco can start with "give me an overview of this codebase" and move toward the function once he knows where it sits. Two further requests help a newcomer. He can ask Claude Code about the coding conventions and patterns the project uses, so his own changes fit in, and he can request a glossary of project-specific terms, which addresses the vocabulary problem that stopped him.